An agency developer inherited a client site pinned to one particular Next.js release, and he needed documentation for that release rather than for the library in general. Context7, the Upstash-maintained documentation plugin for Claude Code, handles this through the library ID, the identifier that Context7 uses for a library. To get documentation for a specific version, the version is included in that ID. The plain ID and a versioned one look like this:

```
/vercel/next.js
/vercel/next.js/v15.1.8
```

He does not have to guess which versions exist. The plugin's `resolve-library-id` tool returns the available versions along with the identifier, so he can pick the one that matches the client's project.